Taking the password protection off a PDF with qpdf depends on one condition: the person running the command must know the password. Given that, `encrypted.pdf` can be written out as `decrypted.pdf` by combining `--password=` with `--decrypt`. The REFERENCE.md of the pdf skill in anthropics/skills marks this step "requires password". In the pattern below, `<password>` stands for the actual password.

```bash
qpdf --password=<password> --decrypt encrypted.pdf decrypted.pdf
```